`list` and `retrieve` are two methods on `client.skills` in the Claude Python SDK, and they answer different questions about Agent Skills (folders of instructions, scripts and resources that extend Claude). `list` enumerates everything available to the workspace, covering Anthropic pre-built Skills as well as custom uploads. `retrieve` requires a `skill_id` and describes that one Skill.

```python
client = anthropic.Anthropic()

for skill in client.skills.list():
    print(f"{skill.id}: {skill.display_name}")

skill = client.skills.retrieve(skill_id="skill_01AbCdEfGhIjKlMnOpQrStUv")
print(skill.display_name, skill.latest_version_id, skill.created_at)
```